`inference_geo` is a model setting in Claude Managed Agents, taking `"us"` or `"global"`, that pins where model inference runs for an agent's sessions. It does not move where data is stored or where the sandbox runs. It works on Claude 4.6 and later models only, and older ones return a 400. The `"us"` value is priced at 1.1×, and leaving the setting unset uses the workspace's default geo. The workspace's `allowed_inference_geos` must allow the value, and in a multiagent roster every pin must match or all be unset. It can also be set per session through an `agent_with_overrides` `model` override.